A language tutoring app resends the same long lesson plan on every turn and reuses it cheaply on the first-party Claude API with a single request-level setting. After the developer ports the app to Amazon Bedrock's `bedrock-runtime` endpoint, each request fails with a 400 error.

That request-level setting is automatic prompt caching, turned on by a top-level `cache_control` field. The feature is generally available on all five Claude platforms: the Claude API, Claude Platform on AWS, Amazon Bedrock, Google Cloud Vertex AI and Microsoft Foundry. The `bedrock-runtime` endpoint is the exception, because it answers a top-level `cache_control` with a 400.

To fix the tutor, the developer removes the top-level field for that endpoint and uses explicit cache breakpoints instead. The exception matters for newer models, since Bedrock serves Claude Fable 5.2 and Claude Mythos 5.2 on `bedrock-runtime` only.